**Q: Silly worry from a sloppy typist: if I fumble a subcommand name, will Claude Code treat it as a prompt and launch a whole session?**

No session starts. When you mistype a subcommand, Claude Code suggests the closest match and then exits. Swapping two letters in `update`, for example, produces this:

```text
$ claude udpate
Did you mean claude update?
```

The message is only a suggestion, so type the corrected command, here `claude update`, to run what you intended.